`POST /v1/organizations/plugin_marketplaces/{marketplace_id}` is the Update Plugin Marketplace endpoint of the Claude API's Plugins API. A call to it sets the default installation setting of one plugin marketplace that belongs to the organization itself. The marketplace is identified by `marketplace_id` in the path, and the default is sent in the body as `default_installation_preference`. The Plugins API is open to Claude Enterprise organizations only; Claude Platform (Claude Console) organizations and organizations with HIPAA readiness enabled cannot use it.